Teams on Amazon's, Google's, or Microsoft's cloud can each hold the key protecting their Anthropic data keys in that cloud's key service. The options are Azure Key Vault, Google Cloud KMS, and AWS KMS. Keeping a key there may appear on your bill from the provider. A key hosted this way and used to wrap the data keys that encrypt stored Claude data is a customer-managed encryption key, or CMEK.